Whenever a GitHub Actions build turns red, someone on Ingrid's team pastes the run number into a coding session and asks what broke. Ingrid wants the workflow to do that itself, and only on failure.

A Claude Code routine (a saved prompt, repositories, and connectors in Claude Code on the web) can be started through the experimental routine fire endpoint. She stores the routine's URL and token as secrets and adds this step:

```yaml
- if: failure()
  env:
    ROUTINE_FIRE_URL: ${{ secrets.ROUTINE_FIRE_URL }}
    ROUTINE_FIRE_TOKEN: ${{ secrets.ROUTINE_FIRE_TOKEN }}
  run: |
    curl -X POST "$ROUTINE_FIRE_URL" \
      -H "Authorization: Bearer $ROUTINE_FIRE_TOKEN" \
      -H "anthropic-version: 2026-10-21" \
      -H "Content-Type: application/json" \
      -d "{\"text\": \"CI failed: $GITHUB_WORKFLOW run $GITHUB_RUN_ID on $GITHUB_REF\"}"
```

The `if: failure()` condition triggers the routine on CI failure. The `env` block exposes both secrets, and `text` tells the routine which workflow, run, and ref failed.